**Q: I travel a lot for client work. Has any actual customer described switching devices halfway through a Claude Cowork session?**

One has. Anthropic's July 7, 2026 announcement of Claude Cowork for mobile and web quoted Armmand Hosseini, who works in Customer Success at Ramp. Hosseini described building a dashboard to keep track of clients while traveling. The session began on a laptop, and Hosseini then picked it up on a phone while waiting for a bag to come out. Hosseini's verdict on the handoff between the two devices was short: "It just held the thread."